Oskar, a tech lead at a ticketing company, is happy for Claude to read colors and fonts from the team's repository. His repo also holds dozens of interface components, some half finished, and he doesn't want them all pulled in or a build started without his say.

With Sync from GitHub, the way to fill a Claude design system from code, components are his choice. Claude lists the components it found and asks which ones to include, so Oskar can select the finished buttons and forms and skip the experiments. Bringing components in requires Claude to run the project's build, and Claude asks him before doing that. The ones he includes can then be used in the designs and prototypes Claude makes. Design systems, which teach Claude a brand, are in beta on Pro, Max, Ultra, Team and Enterprise plans. Free doesn't include them.